A paralegal who was asked to get a new contracts tool ready for the team can't remember any setup command and wonders if plain words will do.

For the commercial-legal plugin in Anthropic's anthropics/claude-for-legal repository, several ordinary phrases are listed as cues for the cold-start-interview skill, which interviews the team and writes its practice profile. The skill's description says to use it when the user says "set up the plugin", "configure commercial contracts", "onboard me" or "let's get started". It is also meant for first use of the plugin, and for cases where the profile is missing or still contains template placeholders. The profile in question is this file:

```
~/.claude/plugins/config/claude-for-legal/commercial-legal/CLAUDE.md
```

The paralegal can type "set up the plugin" or run `/commercial-legal:cold-start-interview` directly.